Mean scores put the three summarization prompts in the same order for both models in the Promptfoo run saved with the Claude Cookbook summarization guide (August 7, 2024). Claude 3 Haiku averaged about 1.42 on `basic_summarize`, 1.44 on `guided_legal_summary` and 1.52 on its best prompt. Claude 3.5 Sonnet moved from roughly 1.09 to 1.33 and then 1.48 across the same sequence. For these two older models, the prompt at the top of the ranking was `summarize_long_document`.